`amount` is nullable on the object that `client.beta.organization.spend_limits.retrieve(...)` returns in the Python SDK (beta). That object is a configured Claude Enterprise spend limit row, where null says only that no numeric limit is set. It does not reveal whether a member is unlimited or held to the plan's included usage. The member's row from `GET /v1/organizations/spend_limits/effective` answers that question.

```python
client = anthropic.Anthropic()

spend_limit = client.beta.organization.spend_limits.retrieve(
    "spl_01AbCdEfGhIjKlMnOpQrSt"
)

amount = spend_limit.amount or "none"
print(f"amount: {amount}")
```